The plan-payroll chain in Anthropic's Small Business plugin ends in a validated run sheet, which the owner keys in, when QuickBooks Payroll is connected. That connector currently holds reads and no run-staging write. The same deliverable applies when neither Gusto nor QuickBooks Payroll is connected, and when Gusto reports blockers. In the blocker case, the run sheet inherits the blocker list from the `payroll-prep` skill. plan-payroll treats a run sheet for manual entry as a complete outcome, not a degraded one.